`assistantResponses` is the content capture category for model response text in Cowork's OpenTelemetry events, but omitting it does not guarantee that responses stay out. On Claude Desktop version 1.17377 or later, events that carry user prompt text also carry model response text by default, even when content capture doesn't include `assistantResponses`. Content capture is the set of settings that picks what events hold beyond metadata. Cowork's OpenTelemetry monitoring is available for Team and Enterprise plans.